Naming a new business idea raises a few practical questions: which names suit the business, whether a given domain is available, and what it costs. A user can put these questions to Claude once the Squarespace plugin from the Claude marketplace is added. Among that plugin's tools, the two that deal with domains are named `squarespace_generate_domain_names` and `squarespace_search_domains`.